**Q: I work with two Anthropic organizations and worry about running Terraform with the wrong key. Could I change the wrong one by accident?**

On the Claude API, the `organization_id` argument guards against that. The Anthropic Terraform provider checks that its credentials belong to the pinned organization before any plan or apply, and it stops on a mismatch:

```text
the configured credentials belong to organization 11111111-..., but the
provider is pinned to organization_id = 00000000-...; refusing to plan or
apply. Use credentials for that organization or update organization_id
```

The message gives both remedies. If the key was the mistake, supply credentials for the pinned organization. If the pin was the mistake, correct `organization_id` in the provider block.